Someone watching the Claude Console after marking a customer for Enterprise Frontier Safeguards (EFS) will never see an approved label, since the Console displays only **Pending** or **Rejected**. The wait is typically a matter of seconds, and it can end with Anthropic declining the customer despite the platform's mark. Confirming a positive result means retrieving the user profile through the API. This is the approval step, the third in standard EFS onboarding.